A university supervisor observing a trainee in an eleventh-grade class sees her answer most of her own questions about a short speech. The middle phases of the grades 9–12 ELA arc in Anthropic's `k12-lesson-plan-creation` skill describe a different division of work.

In Close Reading, students annotate for a specific analytical lens, and a short passage gets multiple reads with different purposes. Academic Discussion is student-to-student: the teacher "probes, does not direct," and a Socratic Seminar references specific passages by line. Craft & Language takes one precision craft move, and students analyze its effect and intent. The Writing Task is a sustained analytical or argumentative response made of arguable claim + textual evidence + analysis, with a counterclaim in argument. For the trainee, the speech would be read several times before students lead the talk.